A request carried over from Claude Haiku 4.5, Claude Sonnet 4, Claude Sonnet 4.5 or Claude Sonnet 4.6 can get a 400 error from Claude Sonnet 5.6 even when its sampling settings are all defaults. The cause is that the body includes `temperature`, `top_p` or `top_k` at all. Remove those fields, and write what you want from the model into the prompt. On an API version before `2026-10-21`, the error is narrower. It appears when a value differs from the default, or when `temperature` and `top_p` are sent together.